The Epiq Discover tools for Claude, offered in the Claude marketplace for the Epiq Discover eDiscovery platform, make every call as the authenticated user. Results are scoped to that user's permissions. When Claude lists projects, browses files or retrieves a document through these tools, what comes back is bounded by what the signed-in person is permitted to access on the platform.